For working with mail in a Fastmail account, Claude has tools whose names cover finding, reading, drafting and tidying messages. Searching and listing folders correspond to `search_email` and `list_folders`, reading to `read_email` and `read_thread`, drafting to `draft_email`, and archiving and deleting to `archive_email` and `delete_email`. All seven belong to the Fastmail MCP server in the Claude marketplace, where MCP is the open standard connecting AI clients to external data and tools.